Anthropic's Bug Bounty Program Guidelines are defined on the company's HackerOne program page, at https://hackerone.com/anthropic. The SECURITY.md file of the anthropics/claude-code GitHub repository, which is the security policy for the Claude Code coding tool, points readers there under the heading "Anthropic Bug Bounty". The file does not list the guidelines itself and instead links to that HackerOne page.